**No environment key, no tunnels, memory only in the cloud: where does this apply?**

Picking between Anthropic's sandbox and your own for Claude Managed Agents (beta) follows different rules on some platforms. MCP tunnels are off the table whichever sandbox you pick. A session can use memory stores only when it runs in a cloud environment. If you self-host, your worker (the program executing tool calls) authenticates with platform credentials and has no environment key. All three rules hold on both Claude Models on Google Cloud (Anthropic managed) and Claude Platform on AWS.